The `tabular-review` skill in Anthropic's `corporate-legal` plugin states that it is not issue spotting. It draws the line against another skill, `diligence-issue-extraction`, which "finds the 30 problems hiding in 2,000 documents". Tabular review instead "answers the same 15 questions about all 2,000 documents". The skill describes both approaches as legitimate, on the grounds that they answer different questions.